**Q: I've been building with LLMs for a few years, and my read is that context engineering is a separate discipline that has little to do with writing prompts. Is that how Anthropic sees it?**

No. Anthropic's article "Best practices for prompt engineering for 2026" ties the two together directly. It calls prompt engineering, the craft of structuring instructions for a model, "the essential building block of context engineering," and it describes context engineering as an increasingly important part of working with LLMs. The article goes further for Claude 5 generation models: it says that prompting is converging with context engineering for them, a shift it sums up as "less scaffolding, more curation." On Anthropic's account, then, one is the foundation of the other, and for that model generation the two are moving closer together.